**I'm not very technical. When Claude finishes differentiating my lesson, will I get a message I can actually follow?**

That is the intent of the instructions. The `k12-lesson-differentiation` skill from anthropics/k12-teacher-skills tells Claude to say in plain words what it made and where it is, and to include the links. Claude also lets you know that you can print the pages after exporting them to PDF, and it asks whether you want any changes. The skill specifically tells Claude not to talk about tools or formats in that message.